`tunnel.domain`, `certificates` and `setup.skip` are the Helm values to inspect before replacing a certificate authority (CA) that setup created for a Claude Enterprise MCP tunnel. In `values.yaml`, or in the Application on Argo CD, `tunnel.domain` must be set, `certificates` must hold only `setupTokenSecret` naming the `tunnel-setup` Secret, and `setup.skip` must not be `true`. Docker Compose has its own condition: the `setup` service and `.env` match the reference deployment, except for your own values, forward proxy lines and any `COMPOSE_PROJECT_NAME` line. Correct whatever differs.